**Q: My app is in one folder and a shared library it imports is in a sibling folder. I launch Claude Code from the app folder. How can Claude get at the library's files too?**

Add the library's folder to `permissions.additionalDirectories`. This Claude Code setting gives Claude file access to directories outside the current one, which is the situation you have with a sibling folder.

You can choose where to set it, because the key is accepted in any settings file. The options are the user file (`~/.claude/settings.json`), the project file (`.claude/settings.json`), the local file (`.claude/settings.local.json`), and the managed settings that an organization deploys.